Customer care and personalization are two jobs of the Claude for commerce shopping agent, which runs inside a business's app. On the care side, it answers questions about orders, delivery, returns, and policies using the business's own order and policy systems. On the personalization side, it remembers what a customer asks it to remember and applies that in later sessions. Claude for commerce is an open-source blueprint for building commerce agents on Claude.